Single sign-on is a requirement of the console on a self-hosted Claude Managed Agents server. The release includes a mock sign-in provider for trying the console on the Docker Compose stack. Make sure port 8080 on your machine is free, then restart the stack from the terminal you use for `docker compose`:

```bash
export COMPOSE_FILE=docker-compose.yml:docker-compose.oidc.yml
docker compose up --build -d
```

Limit this setup to throwaway data, since anyone who reaches the mock provider receives an administrator's token.